A finance partner for an engineering group needs a rough monthly figure before an engineer leaves a demo agent running in the cloud with its standard settings. The infrastructure README of anthropics/riv2025-long-horizon-coding-agent-demo, the archived demo built for AWS re:Invent 2025, estimated the default configuration of 2 vCPU and 8 GB of memory at about $105 per month.

ECS Fargate, which runs the always-on container, made up most of it at ~$85. The EFS file system, sized at 50 GB for the estimate, added ~$15. CloudWatch Logs came to ~$3, Backup to ~$2, and Secrets Manager to ~$0.40. These are the README's approximate figures for the AWS resources it lists, and the repository is no longer maintained, so he should record them as that document's estimate.